# Admin briefing: the Agent SDK credit on Claude Team and Enterprise

**What it is.** From June 15, 2026, eligible members of Claude Team and Enterprise plans can claim a monthly credit reserved for Claude Agent SDK usage.

**What the rollout asked of admins.** No immediate action was required. Eligible users were to be sent an email before June 15, 2026, with details and instructions for claiming the credit themselves.

**Who gets how much.** The amount depends on the plan and, in most cases, the seat type.

- Team, Standard seat: $20 per month
- Team, Premium seat: $100 per month
- Enterprise, usage-based: $20 per month
- Enterprise, seat-based, Premium seat: $200 per month
- Enterprise, seat-based, Standard seat: not eligible

The word "Standard" deserves care when answering staff questions. A Standard seat on Team receives $20, but a Standard seat on a seat-based Enterprise plan cannot claim the credit at all. "Premium" also differs: $100 on Team and $200 on seat-based Enterprise.

**How members claim.** Each eligible person opts in through their own Claude account. One claim is enough, because the credit then refreshes automatically with every billing cycle.

**What cannot be arranged.** The credit is attached to the individual account. An admin cannot gather the credits into an organization-wide balance or move an idle member's credit to a heavy user, and teammates cannot share theirs with one another. On a Team plan with four Premium seats, that means four independent $100 credits, not one $400 fund.